Mechanics using an auto-repair assistant send PNG photos of worn parts along with PDF service manuals. The developer has written two separate Python builders for the Claude request, one per format, and notices that they look almost alike.

With the Files API they differ in a single value. A content block is one typed item in a Messages API message. An uploaded PNG travels in an `"image"` block and an uploaded PDF in a `"document"` block, while the `source` object has the same shape in both: `"type": "file"` plus the upload's ID as `file_id`.

```python
photo_block = {"type": "image", "source": {"type": "file", "file_id": image_file.id}}
manual_block = {"type": "document", "source": {"type": "file", "file_id": uploaded.id}}
```

Here `image_file` and `uploaded` are results of `client.files.upload`, which needs Python SDK 0.124.0 or later. One helper that chooses the block type can replace both builders. The Files API is not available on Amazon Bedrock or Google Vertex AI.